**Where a deployment keeps its opening instruction**

The instruction "Compile yesterday's orders into report.md." appears in Anthropic's example Managed Agents deployment as a text content block inside a user message event:

```json
{"type": "user.message", "content": [{"type": "text", "text": "Compile yesterday's orders into report.md."}]}
```

That `user.message` event is an element of the array called `initial_events`, a top-level field of the `BetaManagedAgentsDeployment` object returned by the beta Claude API endpoint Unpause Deployment. A deployment is a configured instance of an agent.